The Compliance API works retrospectively: you call its `/v1/compliance/*` endpoints to retrieve records once activity in your Claude organization has already taken place. It does not sit in the request path the way inference hooks do, where an AI security server sees each governed prompt before inference and can deny it. Its advantage is depth of data. The Compliance API returns more than inference hooks provide, with organization settings and full non-text files as two examples.